**Q: A teammate's Claude Managed Agents config has a "coordinator" with a list of agents. What does that do, and what can go in the list?**

With `type: "coordinator"` in the `multiagent` parameter (beta Create Agent endpoint, POST `/v1/agents`, `anthropic-beta: managed-agents-2026-04-01`), the session's primary thread orchestrates by spawning session threads. Each thread runs an agent taken from `agents`, a roster of 1 to 20 entries. An agent can be listed as a plain ID string, a versioned reference, or `self`, which permits recursive self-invocation:

```json
"multiagent": {
  "type": "coordinator",
  "agents": [
    "<agent ID>",
    {"type": "agent", "id": "<another agent ID>", "version": 2},
    {"type": "self"}
  ]
}
```

Anthropic recommends `multiagent_20261001` over `coordinator`.